Say two setup tokens were created for one Claude Enterprise MCP tunnel. Revoking them leaves in place any certificate authority (CA) that either token added, so each token gets its own full pass: revoke it, print the CA fingerprints of the tunnel's installs, and compare. A tunnel for which nobody created a setup token needs none of this. The comparison itself is the Owner's task, who checks your printed fingerprints against the list under **Certificates** on the tunnel's page.